**Require this computer** is a setting on Claude Cowork scheduled tasks that makes a task run only while the person's computer is awake and Claude Desktop is open. It turns on when the person picks a folder for Claude to work in while setting up the task. When Claude Desktop doesn't offer the option, the person should ask an admin to turn on **Computer access**.